**Span status `ERROR` and `UNSET` in Claude Code**

OpenTelemetry status `ERROR` is set by just three kinds of span in Claude Code's beta tracing: `llm_request`, `tool.execution`, and `hook`. Each of them sets it when it records a failure. Every other span, including the `claude_code.interaction` root span and the `claude_code.tool` span, always finishes with status `UNSET`, so their status does not reveal whether something beneath them failed.